The `option` package, imported from `github.com/anthropics/anthropic-sdk-go/v2/option`, supplies the functional options of the Anthropic Go SDK. A functional option is a value returned by a function such as `option.WithAPIKey` and handed to the client constructor to configure it. The SDK pairs this style with context-based cancellation: a request method such as `client.Messages.New` expects a `context.Context` ahead of its other arguments.

```go
client := anthropic.NewClient(
	option.WithAPIKey("my-anthropic-api-key"),
)
message, err := client.Messages.New(context.TODO(), anthropic.MessageNewParams{
	Model:     anthropic.ModelClaudeOpus5_6,
	MaxTokens: 1024,
	Messages:  messages,
})
```